**Q: I kept editing while the Claude Security plugin was working on fixes. If a patch no longer applies to my tree, it gets thrown out, doesn't it?**

No. A patch that no longer applies cleanly is reported, never dropped. The reasoning is that the patch was built against the recorded revision, and your working tree may simply have moved since then.

The plugin's `patch_artifacts.py` script validates every written patch against your repository with `git apply --check`, a read-only validation, and records the result. You can find the outcome in the patch's `F<n>.md` note, named for the finding id, and in the `apply_check` field of `patches.jsonl`.